**I've had `Bash(git * main)` in my Claude Code settings for ages with no complaint. Why the warning now, and why does my coworker see it in a different form?**

Version differences explain both. Before v2.1.246, Claude Code accepted `Bash` allow rules with a wildcard ahead of the rest of the command and said nothing, so an upgrade past that point would surface the warning for an old rule.

The display changed later. Before v2.1.305, an interactive session printed the full warning on stderr. From v2.1.305, it shows a short row below the startup banner and writes the full text to the debug log. A coworker on a build between those two versions would get the long stderr message where you get the row.